A developer debugging a greenhouse-sensor summarizer copies a cURL command from a colleague who signs her requests. He holds only a key from the Amazon Bedrock console and is unsure which parts of the command to keep.

For direct HTTP requests to Claude in Amazon Bedrock (`/anthropic/v1/messages` on `bedrock-mantle`), a bearer token, which AWS calls an Amazon Bedrock API key, takes the place of signing. He adds one of these two headers:

```
x-api-key: <token>
```

```
Authorization: Bearer <token>
```

Then he strips out the request-signing parts of the copied command, such as the `x-amz-security-token` header and cURL's `--aws-sigv4` and `-u` options. If his token is the short-term type, the request must go to the AWS region where he generated it. Bearer tokens remain the least preferred authentication path and are meant for software that can't sign requests.